A freelance developer wants two AI coding tasks running on the same project at once, one on a bug and one on a feature. She worries that both will edit the same files and trample each other's work.

Andy Fang, co-founder and CTO of DoorDash, described how he handles this with Claude Code in Anthropic's Office Hours interview with Boris Cherny. He has multiple repositories set up and tries to keep a couple of sessions going at a time.

When he wants multiple sessions on a single repository, Fang said, he uses a git worktree, which lets him code in that repo without conflicts. His arrangement therefore covers two cases: sessions spread across several repositories, and a worktree when sessions share one. The freelancer's bug and feature belong to the second case, where Fang reaches for the worktree.